Signing key replacement is a conditional step in upgrading self-hosted Claude Managed Agents, on Kubernetes or Docker Compose. It applies to deployments whose encryption key (the key a server needs to start, set in `CMA_STORE__CREDENTIALS_ENCRYPTION_KEY`) was rotated at any point because it might have leaked. Its place in the sequence is specific: replace the signing key once the database backup is done and before you start the new release.